**Two of my intent labels are close cousins. I've given Claude examples of both. Enough?**

For particularly nuanced intents, go one step further than examples. State in the prompt what sets each intent apart, so that Claude can apply the same distinction to tickets it hasn't been shown.

Say your Claude API ticket router on `claude-haiku-5-5` separates Invoice Clarification from Refund Requests. Keep the examples and add wording along these lines:

```text
Invoice Clarification: the customer wants a charge explained.
Refund Requests: the customer wants money returned.
```

The examples show particular tickets with their correct labels, and the written distinction supplies the rule behind those labels. Your own definitions should reflect how your support team draws the line.